Twice now, the developer of a tool that turns plain-English questions into SQL with Claude has read up on testing language-model apps. Both times he came away with notes and nothing he could execute.

The `/claude-api build-eval` command is meant for his position:

```
/claude-api build-eval
```

It runs an interview made of questions and sign-offs, and its end product is a runnable eval that he trusts, not a document about evals. An eval here means input examples, a way to run the app on each one, and a way to grade each output. The first question asks what he wants to measure. Most decisions arrive as multiple-choice questions with a recommended option listed first. Two points, the inputs and the grading method, wait for his explicit approval. The runner is fitted to his existing codebase and is usually a plain Python script.